Lucía, an office manager at an architecture firm, sees a short string of numbers and asterisks describing when the morning briefing agent runs. She wants to decode it, and one agent's string ends in 7, which puzzles her.

That string is `schedule.cron.expression` in the `anthropic_beta_deployment` data source of the Anthropic Terraform provider (public beta), which reads a configured instance of an agent. It is a 5-field POSIX cron expression, and the fields come in this order: minute, hour, day-of-month, month, day-of-week. The briefing agent's value is:

```
0 9 * * 1-5
```

That means weekdays at 9am: minute 0, hour 9, and days 1 through 5 of the week. Day-of-week runs from 0 to 7, and both 0 and 7 mean Sunday, so the string ending in 7 names Sunday just as 0 would.